A consultancy builds inventory assistants for retailers, and each client buys Claude through a different cloud. The lead developer wants one infrastructure-as-code approach for all of them and needs to know how far it reaches on each platform.

The Terraform provider for Claude Platform, in beta with the Terraform Registry source address `anthropics/anthropic`, works beyond the direct platform, but coverage varies. The provider's resource types include organization items such as workspaces and Claude Managed Agents items such as agents and vaults.

On Claude Platform on AWS and on Claude Models on Google Cloud (Anthropic managed), many of these resources can be managed, which is not the same as all of them. For Claude Managed Agents on Amazon Bedrock, the manageable resources are agents, memory stores, and memories. The developer should write the Bedrock client's configuration around those three types.